# How to open Claude for iOS from the Lock Screen

Claude for iOS can be launched from the Lock Screen once you place a shortcut there. This option is available on iOS 18 and above.

## What you are adding

The item to look for is named "Open Claude." It carries that same name wherever iOS lets you set up quick access to the app, so you will also meet "Open Claude" when configuring the Control Center or the Action button. On the Lock Screen, it goes into one of the two circular slots at the bottom of the screen. Either slot works, and you select it by clicking an empty area on that slot.

## Steps

1. Tap and hold the Lock Screen. This opens Customize Wallpaper.
2. Tap "Customize."
3. Choose "Lock Screen."
4. Find the two bottom circular slots and click an empty area on either one.
5. Scroll until you reach "Open Claude" and add it.
6. Click "Done" in the top right corner.

## Using the shortcut

With setup finished, tap and hold the "Open Claude" shortcut on the Lock Screen to open Claude for iOS. Tapping and holding therefore appears twice in this process with different results. During setup, you tap and hold the Lock Screen itself to reach Customize Wallpaper. Afterward, you tap and hold the shortcut in its circular slot to open the app.